Writing `"5"` when $5 is meant sets a five-cent limit, because Claude Managed Agents (beta) expresses spending caps as a string of cents. Five dollars is `"500"`, and the currency has to be `USD`. To limit the spend of every session that a scheduled deployment fires on its cron schedule, supply the same object a session accepts, shown here as a Python dictionary:

```python
budget = {
    "type": "limit",
    "max_list_cost": {"amount": "500", "currency": "USD"},
}
```

The deployment field that takes it is `budget`.